Priya maintains a desktop coding assistant that connects to tools over the Model Context Protocol (MCP). A colleague forwards her a proposal about what clients must do before installing servers on a user's machine, and she wonders whether she can treat it as her final checklist.

The document is SEP-1024, "MCP Client Security Requirements for Local Server Installation." Den Delimarsky authored it, it was created on 2025-07-22, its type is Standards Track, and it reached Final status. Having reached that status, it is kept as a historical record of the design as accepted, and protocol changes made after finalization do not appear in it. Priya can read SEP-1024 to understand the accepted design and its reasoning, but she should take the authoritative requirements from the current MCP specification and its changelog.